The proposal-builder skill in Anthropic's Small Business plugin gives Claude a two-step method for scrappy notes, the brief job notes an owner might type on a phone. Claude is told to extract what is there and then list what is missing as direct questions, keeping to the smallest set that would let the price be real. The skill's sample reply reads:

```
Enough here to draft the shape of it. Three things I need before the number
means anything:
  - Square footage of the space
  - Is the existing ductwork staying?
  - Any deadline you know about?
```

Its guidance is "Three questions, not a form," because the owner is answering on a phone.